Calling a JSON parser on every response worked well for a chess-tournament platform's log tooling until the developer reached the raw building blocks of the Access Transparency log. Two endpoints returned bytes that the parser rejected.

Both belong to the transparency log (beta) in the Compliance API, and both return `application/octet-stream` in the layout that C2SP tlog-tiles, an open specification for serving such logs, defines.

| Resource | Request | Contents |
| --- | --- | --- |
| Hash tile | `GET /v1/compliance/transparency_log/tile/{level}/{index}` | Concatenated 32-byte SHA-256 hashes |
| Entry bundle | `GET /v1/compliance/transparency_log/tile/entries/{index}` | Consecutive leaf entries, each prefixed with its big-endian `uint16` length |

A hash tile is split into fixed chunks:

```python
hashes = [body[i:i + 32] for i in range(0, len(body), 32)]
```

An entry bundle is read by taking two length bytes, then that many bytes, repeatedly. Hash tiles are the unit from which tlog-tiles clients compute proofs themselves.